Inline comments in Claude Design let a user click a specific part of the canvas, where the design is displayed, and request a targeted change such as "Make this section collapsible." This is faster than describing the location in chat. An intermittent issue can make comments disappear before Claude reads them. If comments aren't being picked up, the known workaround is to paste the feedback directly into the chat.